**Who should plan traffic separation first?**

Not every business setting up user profiles for Claude on a cloud platform is told to plan traffic separation, but one group should do so before linking anything. Linking here means connecting a cloud account or project to the organization holding the user profiles that attribute requests to end customers. The plan for separating traffic is made together with the Anthropic account team. The group it applies to is businesses that offer their end customers zero data retention (ZDR).